An online chemistry course offers an exam-preparation agent on the Claude API, and students work with it for whole evenings in one conversation. To stay under the context window limit, the developer wrote a routine that condenses the oldest turns and splices the result back into the history. It is more code than she wants to maintain.

Compaction does this job on the platform. It is meant for conversations likely to reach or exceed the context window limit. The summarizing runs server-side, and the summary of earlier context is placed in a compaction block. One responsibility stays with her harness: handling `response.content` correctly is critical for any agent that uses compaction. Compaction also works within a session only, so it won't carry a student's progress to the following evening; memory covers that.